**How do I see when my Claude message batch was created, when it finished, and when it expires? I'm using Python.**

Fetch the batch by its ID with `client.beta.messages.batches.retrieve(batch_id)` in the Anthropic Python SDK. The Message Batches API, which runs many Messages requests asynchronously, returns a batch object carrying `id`, `processing_status`, `created_at`, `ended_at` and `expires_at`. The Claude Cookbook's batch processing example from October 8, 2024 makes this call to print a short summary before it reads any results:

```python
import anthropic

client = anthropic.Anthropic()

batch = client.beta.messages.batches.retrieve(batch_id)
print(f"Batch {batch.id} Summary:")
print(f"Status: {batch.processing_status}")
print(f"Created: {batch.created_at}")
print(f"Ended: {batch.ended_at}")
print(f"Expires: {batch.expires_at}")
```

In that example's output, `ended_at` showed `None` while the batch was still `in_progress`.